Three environment files sit in the repository of a warehouse-picking assistant, one each for Amazon Bedrock, Amazon Bedrock (bedrock-runtime) and Claude Platform on AWS. The developer wants to know which can share settings for the code that retries refusals on another model without paying full price to re-cache the long inventory prompt.

That code relies on fallback credit, a Messages API beta in which the retry sends the refusal's `fallback_credit_token`. The two Bedrock environments have identical header choices: `fallback-credit-2026-07-01` or `fallback-credit-2026-06-01`. Claude Platform on AWS follows the Claude API, with four choices: those two plus `server-side-fallback-2026-07-01` and `server-side-fallback-2026-06-01`.

A `fallback-credit-*` header can therefore be shared by all three files, while a `server-side-fallback-*` header belongs only in the Claude Platform on AWS file. On Amazon Bedrock, the token is bound to the caller identity, because there are no workspaces.